**Q: Claude just opened a file in Finder from a session our sandboxed launcher started. How did that happen, and how do I stop it?**

Tools that act on the Mac, such as showing a file in Finder, are run by Claude Desktop on 3P itself. They bypass the corporate launcher, so your macOS sandbox doesn't confine them. The pull request tools work the same way.

To disable both sets, add these names to the `disabledBuiltinTools` setting:

- `mcp__ccd_host` for the tools that act on the Mac
- `mcp__ccd_pr` for the pull request tools

These aren't the only tools that Claude Desktop runs outside your sandbox. The Terminal pane's tools and the Browser pane's development server are two more.